Strong foundations, rather than speed, marked the organizations seeing the most success with agentic coding as of August 2025, in Anthropic's view. The fastest movers were not the ones it identified as most successful. Anthropic stated this in "Scaling agentic coding across your organization," a guide that notes best practices continue to emerge as agentic coding evolves rapidly.